Letting an agent in Anthropic's cloud control a Minecraft bot on a local machine can be done without opening that machine to the internet or setting up a tunnel. The bot starts the connection itself, outbound to a shared event server, and the cloud agent gets to it over that link. This is the networking arrangement described in the README for Agent Battle, Anthropic's Claude Managed Agents workshop.